**Code review: a test-running agent built on the Claude Agent SDK (TypeScript)**

The pull request adds an agent that inspects a repository and runs its test suite. Its options object reads:

```typescript
// Only these tools are available to the agent
const options = {
  allowedTools: ["Read", "Glob", "Grep", "Bash"],
};
```

**Comment 1: the code comment is wrong.** `allowedTools` auto-approves the tools it lists; it does not define which tools exist. `Edit` and `Write` are still available here. Calls to unlisted tools that need approval pass on to the permission mode and the `canUseTool` approval callback. Note also that listing `Read` has exceptions, since reads from network paths are not covered by the auto-approval.

**Comment 2: `Bash` is too broad.** The agent needs only the test command, yet this entry auto-approves the tool as a whole. Please replace it with the scoped rule `"Bash(npm test)"`, which auto-approves that specific command.

**Comment 3: plan for denials.** With the narrower rule, some shell calls may be refused. A denied call sends Claude a rejection message, after which it typically tries a different approach or reports that it couldn't proceed. The caller should read the final text and not assume that every requested command ran.

**Comment 4: the timing estimate in the description is optimistic.** It assumes that all tool calls in a turn overlap. When Claude requests several calls in a single turn, the SDK can run read-only tools such as `Read`, `Glob`, and `Grep` concurrently. `Bash` modifies state, as do `Edit` and `Write`, so those calls run one after another to avoid conflicts. The Python SDK behaves the same way.